`client.messages.create(**params)` is the method in the Anthropic Python SDK that creates a message. Called on an SDK client object (named `client` here), it takes the request parameters as keyword arguments, sends them in a POST request to `/v1/messages`, and returns an object of type `Message`.

```python
# params: a dict holding the request's keyword arguments
message = client.messages.create(**params)  # -> Message
```

It belongs to the Messages resource, `client.messages`, alongside `stream` and `count_tokens`.